**I'd like Claude Code kept out of my `secrets` directory, but there's a `public` subfolder in there that's harmless. Can I deny the parent and use an exclamation mark to let that one subfolder back in?**

That combination won't work. You're describing these two deny rules:

```text
Read(secrets/**)
Read(!secrets/public/**)
```

The second is a negation, a `!` pattern that exempts paths from `path` or `./path` rules listed earlier in the same source. However, a negation in a Claude Code deny or ask rule can't reopen files inside a directory that another rule blocks as a whole. `Read(secrets/**)` blocks the entire directory, so `secrets/public` stays blocked together with everything else under `secrets`.

Negations do work for exempting files from a filename pattern, such as `Read(!sample.env)` placed after `Read(*.env)`.